**Key rotation in the Access Transparency transparency log**

A key rotation in the Compliance API's Access Transparency transparency log (beta) is a cutover. From some checkpoint onward, the new key signs new checkpoints, the log's signed statements of size and root hash, in place of the key it replaces. When the rotation is planned, the new key shows up in `log_keys`, the array returned by `GET /v1/compliance/transparency_log/keys`, before it has signed anything. Earlier keys remain listed, so a checkpoint saved before the rotation keeps verifying.